**I manage the budget for several Claude deployments and need to know which one is responsible for what we spend. Does Anthropic offer a breakdown like that?**

It does, through Workspaces in the Anthropic API Console. A Workspace is a unique environment that groups API keys, usage data and settings by project or environment. As announced in September 2024, Workspaces give insight into both API usage and costs, broken down by workspace. If each deployment is organized into its own Workspace, the breakdown lines up with your deployments. According to Anthropic, this view makes it easier to track and optimize resource allocation.